A crowdfunding site wants category tags on years of finished campaign pages. Its developer plans to line the pages up for an agent on Claude Managed Agents, let them trickle through over a weekend, and collect a discount for being patient.

That discount will not arrive. Managed Agents sessions are stateful and interactive, so there is no batch mode, and the Batch API discount does not apply to them. However slowly the queue is fed, the tokens are billed without it, and session runtime adds $0.08 USD per session-hour.

For tasks that are not time-sensitive, the cost-saving choice is the Batch API, used outside Managed Agents sessions. Tagging old campaign pages fits that description. Batch API and prompt caching discounts can also be combined, which helps if every request repeats the same list of categories.